**Our users find it confusing to see both a regular and a "1M" version of each model in Claude Desktop. How do I show only one and have it use the big context?**

Add `prefer1m: true` next to `supports1m: true` on the model's `inferenceModels` entry. Claude Desktop on third-party (3P) then shows the model as one picker entry, and new conversations with it use the 1M context window:

```json
{
  "inferenceModels": [
    { "name": "my-gateway-alias", "supports1m": true, "prefer1m": true }
  ]
}
```

To do this for every entry that sets `supports1m`, set `modelPrefer1mContext` to `true`. When model discovery fills the picker from a gateway, that key applies to every model the gateway marks as supporting 1M. Set `supports1m` only when your deployment accepts 1M-token requests for the model, or those requests fail at the provider.